Marisol runs a bakery and has chosen her new morning baker. The offer letter is written, and she would like it set up for electronic signature without clicking through an e-signature site herself.

The job-post-builder skill in Anthropic's Small Business plugin, found in the GitHub repository anthropics/knowledge-work-plugins, covers this in its Phase 6, which routes the offer letter to DocuSign. The step has one condition: it runs only when the user chose DocuSign in Phase 1. If Marisol did not make that choice at the start, the DocuSign routing does not apply.

To do the work, the skill uses Claude in Chrome to drive the DocuSign web interface, so the owner does not have to touch DocuSign manually. The flow ends with a saved draft, which Marisol reviews before she confirms that it should be sent.